The `provider "anthropic"` block configures the Anthropic Terraform provider, which manages an Anthropic organization as code. It takes an `organization_id` argument, and the value for that argument comes from Organization settings in the Claude Console. The provider's README shows the block with an all-zero placeholder in place of a real ID:

```hcl
provider "anthropic" {
  organization_id = "00000000-0000-0000-0000-000000000000" # From Organization settings in the Claude Console
}
```